**A check that Claude can never pass**

Tomás wrote a script that sends Claude Code back to work until a changelog file exists. One day the file could not be created at all, and the script kept pushing Claude at the same impossible demand.

His script is a `Stop` hook, which runs when the main agent finishes responding and can block the stop. The hook's JSON input includes `stop_hook_active`, which is `true` when Claude Code is already continuing as a result of a stop hook. A hook should check this value, or process the transcript, to avoid blocking on a condition that will never resolve.

```bash
#!/bin/bash
INPUT=$(cat)
if [ "$(echo "$INPUT" | jq -r '.stop_hook_active')" = "true" ]; then
  exit 0
fi
if [ ! -f CHANGELOG.md ]; then
  echo "Create CHANGELOG.md before you stop." >&2
  exit 2
fi
exit 0
```

Exit code 2 blocks and gives Claude the stderr message. This version lets Claude stop once a stop hook has already continued the turn.